The standalone Claude Science app had two end dates, as Anthropic stated on December 15, 2026. It would be available until December 16, 2026, on Pro, Max, Ultra, and Team plans, and until January 8, 2027, on Enterprise plans. Anthropic noted that it had shared these dates with app users and admins earlier in December 2026.